The prototype of a wedding-planning agent is about to get real customers. So far its developer has reseeded test data by hand after every reboot, and he has added a PostgreSQL connection string without seeing the data persist as he intended.

Where a self-hosted Claude Managed Agents server keeps its data depends on `store.backend` (`CMA_STORE__BACKEND`). The default is `memory`, which a restart erases. The other value is `postgres`:

```yaml
store:
  backend: postgres
```

This choice has to come first, since the other database settings, such as `store.database_url` and `store.pool_max_conns`, apply only with `store.backend: postgres`. Switching also brings requirements. The connection string becomes mandatory, a server API key is needed unless `auth.refuse_server_api_key` is `true`, and an encryption key for stored credentials is needed unless `store.allow_unencrypted_credentials` is `true`.